**Q: PDF form, research-agent pdf skill. First step?**

Check whether the PDF has fillable form fields. FORMS.md, the form-filling guide in the pdf skill of the research-agent demo (anthropics/claude-agent-sdk-demos), tells Claude to start by running this command from the directory that holds FORMS.md:

```
python scripts/check_fillable_fields <file.pdf>
```

The result decides which branch of the guide applies. When the PDF has fillable fields, Claude follows the "Fillable fields" instructions, which extract the field information and set values on those fields. When it has none, Claude follows the "Non-fillable fields" instructions, which locate the entry areas visually and add the data as text annotations.